**One reason a listed plugin never appears**

A plugin marketplace, the `marketplace.json` catalog that an organization uses to distribute Claude plugins, can load in Claude Desktop on 3P while one of its plugins stays absent from the **Plugins** page. How the repository stores the plugin's files is worth checking. Anything kept in Git Large File Storage (LFS) reaches the device as a placeholder, and the plugin can drop off the page when the file stored that way is its `plugin.json`.